**Only one subagent, skill, or command moved to another model**

A Claude Code session can stay on its own model while a single subagent, skill, or command is moved to a substitute. This happens, for example, when the `model` frontmatter of that item names a model the organization restricts. The replacement applies to that item alone. The sign of this case is how the message opens: the restricted-model notice, the one containing `is restricted by your organization's settings`, starts with the subagent, skill, or command name.